**Q: I've got a "Leave" button and an "End for everyone" button in my Zoom Video SDK for Web app. My guess is that both use the same method with a different argument, and that only the host can use the second. Right?**

Correct on both counts. Both buttons call `leave` on the SDK client. With no argument, `await client.leave()` takes you out of the session while the other participants stay. Passing `true`, as in `await client.leave(true)`, ends the session for all participants, and that is host only. The partner-built Zoom plugin's web reference shows the pair like this:

```javascript
// Leave session (others stay)
await client.leave();

// End session for ALL participants (host only)
await client.leave(true);
```